**Questions and answers about Claude Tag artifacts**

An artifact in Claude Tag is a web page on claude.ai that a session publishes, with the link posted in the Slack thread.

**How do I change a page after it's published?**
Ask Claude in the Slack thread, or send Claude a comment on the page. Commenting is open to anyone who can post in the channel.

**Why won't Claude publish an artifact in my channel?**
Look at the channel's setting and its members. For as long as a Slack guest is present in a channel set to **Channel only**, Claude doesn't publish artifacts there.

**Can I show the page to colleagues who aren't in the channel?**
Yes, if you are a channel member with a Claude account in your organization. You can share it with other people in the organization. You can also share it with the whole organization, unless an Owner has turned off **Organization-wide sharing** under **Organization settings > Artifacts**.

**We turned that toggle off. Does the page now stay within its channel?**
No. A channel member can still share it with a different channel where both the member and Claude are present, even a public one.

**Do these rules cover artifacts I publish from Claude Code?**
They don't. A Claude Tag artifact's access is tied to its source Slack channel. An artifact from your own Claude Code session is yours, and you control who can open it. Your plan and organization settings determine which sharing options you have.